"What exactly would this add to our agents?" an engineering manager asks before approving a new database helper for her team. She keeps a list of the tools each add-on brings, and she wants the precise names for it.

For pg-aiguide, a plugin in the Claude marketplace that gives an agent Postgres skills and documentation, the answer is short. Its listing names two tools:

- `search_docs`
- `view_skill`

The listing gives the names alone, and they line up with its summary of the plugin, "Search pg and Tiger docs, learn database skills". That summary covers searching the Postgres (pg) and Tiger documentation and learning database skills. The manager records both names under pg-aiguide, along with the page where they appear, claude.com/marketplace/plugins/pg-aiguide.